The owner of a small furniture shop has a chatbot answering customers on her behalf, and she sends promotions over WhatsApp. She already spends much of her day working in Claude and wonders whether she can look at what her bot has been saying, and manage her messaging, from there.

If her bot is a Palmate project, the Palmate plugin in the Claude marketplace addresses this. It lets users work with Palmate from Claude in three ways. They can read their chatbot projects, conversations and statistics. They can run their WhatsApp templates and campaigns. They can also ask Palmate for changes, which are made as change requests. To get the plugin, she opens its page at claude.com/marketplace/plugins/palmate and chooses "Add to Claude", which opens in a new tab.